Does rewriting a stored agent's instructions overwrite what was there before? In Claude Managed Agents it does not. The change is recorded as an additional version of the same agent, and the existing version is never modified, because agent objects are immutable per version. The Java SDK's beta API lets a session name one specific version when it is created:

```java
var session = client.beta().sessions().create(SessionCreateParams.builder()
    .agent(BetaManagedAgentsAgentParams.builder()
        .id(agent.id())
        .version(agent.version())
        .build())
    .environmentId(environment.id())
    .build());
```

Here `agent` and `environment` are objects that were created earlier.